**Q: "Available on AWS" seems to mean several things for Claude. For switching effort inside a conversation, is there one AWS list of models?**

There are three, one per route. Per-message effort (a Messages API beta that sets a new effort level through a system message) is listed as follows:

- **Amazon Bedrock:** Claude Fable 5.1, Mythos 5.1, Opus 5.5
- **Amazon Bedrock (`bedrock-runtime`):** Claude Fable 5.2, Mythos 5.2, Fable 5.1, Opus 5.6, Opus 5.5, Sonnet 5.6
- **Claude Platform on AWS:** Claude Fable 5.2, Fable 5.1, Opus 5.6, Opus 5.5, Opus 5, Sonnet 5.6, Sonnet 5.5, Haiku 5.5

The overlap across all three is just Claude Fable 5.1 and Claude Opus 5.5. On `bedrock-runtime`, send `mid-conversation-output-config-2026-07-01` in the body's `anthropic_beta` array instead of a header.